**Q: My work is maritime law, so none of privacy-legal's practice categories fit. Do I have to pick the closest one?**

No. The `cold-start-interview` skill of the privacy-legal plugin, in Anthropic's claude-for-legal repository, names maritime among practices that may fall outside its standard categories, along with international arbitration, public international law, amicus-only work, academic consulting, pro bono panels, tribal court and military justice. Claude is told to invite a description in your own words, build the practice profile from it, and flag which template fields were filled, adapted, or left empty because they don't apply. The skill's stated reason: "A profile built from a forced fit is worse than a sparse profile built from what's actually true."